Anthropic's HIPAA readiness, the arrangement for processing protected health information (PHI) with Claude under a Business Associate Agreement, excludes partner-operated platforms. Two are named: Claude Models on Google Cloud (Google managed) and Amazon Bedrock. For those, consult the platform's own compliance documentation. Third-party integrations are excluded too, which means any data processed by external tools or services that you connect to your application is not covered by HIPAA readiness.